**Making Claude think less to cut API costs**

*Thinking is eating our Claude API budget, even on easy requests. Is there a knob that makes Claude reason less, and what's the catch?*

Lower the effort level. With less effort, Claude thinks on fewer occasions and spends less time when it does think. Since thinking tokens are billed as output tokens, that reduction shows up in your spend. The catch is quality: difficult tasks can get worse answers at a lower level. Run your own prompts at several effort levels and compare the results before choosing one. While you test, `usage.output_tokens_details.thinking_tokens` in each response shows how many tokens went to thinking, so you can weigh the savings against answer quality.